**Q: The Managed Agents TypeScript MCP server says `CLAUDE_ENVIRONMENT_ID is required`. I exported that variable in my shell, so Claude Desktop should pick it up, shouldn't it?**

It won't. For the server in anthropics/claude-quickstarts (`managed-agents/mcp-server-typescript`), this error means the `env` block is missing from the Claude Desktop config. Desktop spawns the server as a stdio subprocess, and stdio servers don't read your shell's environment. Put the values in the server's config entry:

```json
"env": {
  "ANTHROPIC_API_KEY": "<your key>",
  "CLAUDE_ENVIRONMENT_ID": "<from step 1>"
}
```

Here `<from step 1>` is the ID of the environment created during setup. With Claude Code, check the `--env-file` path in the registration command instead:

```bash
claude mcp add managed-agents -- bun --env-file="$PWD/.env" run "$PWD/src/server.ts"
```